The D&B Risk Analytics plugin for Claude, from Dun & Bradstreet, includes four tools whose names refer to corporate linkage, ownership and counterparties: `RACorporateLinkageTool`, `RAUltimateBeneficialOwnerTool`, `RAControlAndOwnershipTool` and `RACounterpartiesTool`. They are part of the plugin's list of 24 tools. Dun & Bradstreet says the plugin's risk workflows use relationship-aware business context from the D&B Commercial Graph™.